**`ServiceAccountRemoveResponse` fields (Claude API)**

`ServiceAccountRemoveResponse` is the Claude API object that describes a service account's removal from a workspace. It has three fields:

```
type: "service_account_workspace_member_deleted"
service_account_id: string
workspace_id: string
```

The `type` field holds `"service_account_workspace_member_deleted"`, which is also its default value. The other two fields, `service_account_id` and `workspace_id`, are both strings.